Nobody at the genealogy-research startup remembers creating it, yet a new entry named **Claude Code** has appeared in the Claude Console next to the areas for the record-matching service. The admin wonders whether someone's account was misused.

Anthropic creates this workspace automatically. A workspace is a separate section of a Claude Platform organization's API usage, and the Claude Code workspace appears the first time any member signs in to Claude Code with their Claude Console account. That member is added to it, as is each member who signs in later. It isolates Claude Code's API keys, usage and rate limits from the organization's other workloads. Claude Code mints a per-user key there at sign-in, and keys cannot be created in it manually from the Console. Admins can cap its share of the organization's limits under Rate limits in the Claude Console.